**Design note: the shape of a measured search's report**

*Context.* A measured latency search on a Claude API workload sweeps model, effort and thinking together, and each combination of those three is a configuration. It also tries combinations, meaning sets of other changes switched on together. The search runs in passes on an eval, and every pass includes the baseline (the current setup). The report keeps the skeleton of the standard latency report, with the choices below.

*Every configuration is shown.* Under its results, the report carries a plot or a table of all configurations, not only the two chosen results.

*One table records what was tried.* That job goes to the options table, which gives each lever (candidate change) looked at its own row:

`Option | What it moves | Status | Result: seconds, quality, cost | Note`

*Results are relative to the pass.* The Result cell starts with a ratio whose denominator is the baseline from the same pass, reported with its interval. Quality and cost per task follow it, so a speed figure sits beside the other two numbers.

*Two sections are added.*

1. **The rules written beforehand** sets out the decision rules fixed in advance, together with the budget that the user approved and the amount spent.
2. **Combinations by configurations** says what the first pass dropped, the number on which it was dropped, and what was left out.

Together, these parts show a reader how the search was to be judged, what it cost, and where it narrowed the field.